On Sunday evening an advisor faces six client meetings in the coming week, a set of follow-up notes to write afterward and a list of prospects to look over. Pulling everything together usually takes her hours.

Orion offers a plugin for Claude for Financial Advisors, Anthropic's offering for advisory teams. Orion said the plugin brings a firm's portfolio data and CRM (customer relationship management) data into three tasks: meeting prep, follow-up drafts and pipeline review. All of this happens within the firm's existing permissions and controls, according to Orion.

Orion explained the purpose this way: "Clients never see the work behind a good meeting, but they feel it when it's missing." It said the technology handles more of the preparation in the background, so the advisor can stay focused on the client and the conversation and walk in prepared.